`stop_reason: "end_turn"` marks the end of one of Claude's turns, which is not always the end of the job. With async tools on the Claude Messages API, an application answers a slow tool call right away with a `tool_result` whose `status` is `"running"` and sends the outcome later. Claude can return `end_turn`, with no tool call in the response, while that outcome is still pending. A loop that exits at this point never delivers the call's result. The loop should keep going until no call is running.